A developer building a coding helper for a bootcamp noticed students spending half of each session copying suggested fixes out of a chat window and pasting them into the wrong lines. She wanted the assistant to open the file and make the correction itself.

Claude Platform has a tool for this: the text editor tool, whose schema Anthropic defines. Once it is included in a Messages API request under the name `str_replace_based_edit_tool`, Claude can view, create and modify text files. That turns Claude from an adviser who proposes changes into one that works on the files directly, debugging, fixing and improving code or other text documents. The bootcamp's application carries out each file operation that Claude requests and sends the result back, so the student's file ends up corrected.